# Exercise: predict what these filtered queries return

These problems use the beta Usage and Cost Analytics API on Claude Platform (header `anthropic-beta: analytics-usage-cost-2026-08-24`) for a Claude Console organization. Date parameters are omitted, and `apikey_...` stands for a full key ID.

**Query A**

```text
GET /v1/organizations/analytics/usage?models[]=claude-opus-5-6&models[]=claude-sonnet-5&api_key_ids[]=apikey_...
```

Repeating a bracketed filter supplies several values, up to 100 per filter. Values of one filter are joined with OR and separate filters with AND, so this selects usage of either model that the given key also authenticated. Filters need no grouping. Since `group_by[]` and `time_bucket_width` are both absent, the answer is one row totaling the range. With grouping, each row would be one combination of the grouped dimensions.

**Query B**

```text
GET /v1/organizations/analytics/usage?models[]=claude-opsu-5-6
```

The name has two letters swapped. The API raises no error, and the value simply matches no usage.

**Query C**

```text
GET /v1/organizations/analytics/usage?actor_ids[]=apikey_...
```

An actor is the identity a request is attributed to. This filter keeps only requests whose actor is the key itself. To capture everything the key authenticated, regardless of attribution, pass the ID to `api_key_ids[]` as in Query A.

**Query D**

```text
GET /v1/organizations/analytics/usage?api_key_ids[]=apikey_...&api_key_ids[]=
```

The second entry is deliberately empty. It stands for usage with no API key, so by the OR rule the result covers that key's requests together with keyless usage.

Before writing a new filter, confirm that it exists: most groupable dimensions have a matching list filter, but not every one does.